**Why did my Managed Agents session pause?**

An agent in the Claude API's Managed Agents beta can go idle for five different reasons. It may have finished its turn (`end_turn`), be blocked on input from the client (`requires_action`), have run out of retries after errors (`retries_exhausted`), have been stopped by the session budget (`budget_reached`), or have had its model response refused (`refusal`). A client finds out which one applies by reading `stop_reason.type` on the `session.status_idle` event. Note that `stop_reason` is an object holding a `type`, not a plain string.